A property-management company uses the Claude API to triage tenant maintenance requests into work orders. Its dashboard charts the price paid per thousand tokens, and the line has been falling for weeks, yet the monthly bill keeps climbing and dispatchers redo more tickets by hand.

The dashboard tracks the wrong unit. Claude API spend is optimized as cost per completed task, not cost per token. Here the task is one correct work order, so the number to chart is everything spent, failed attempts and retries included, divided by the work orders that came out right. Each cost decision then reads cost and quality together. If the company runs distinct traffic classes, such as a live intake form and a nightly cleanup job, it computes the figure per class, because cost per task means nothing when blended across them.